**Counting Claude Academy enrollments per course. Do I group by title, and do I need to dedupe members who appear twice in a course?**

Group by `course_id`, the course's ID, and use `course_title` as a display label. An enrollment from the Admin API carries both:

```json
"type": "academy_enrollment",
"course_id": "acco_tk9do23ky8ac",
"course_title": "Claude Code 101"
```

The title is in English, and it is `null` if the course isn't offered to your organization, so grouping by title could lump different untitled courses together. As for duplicates, a member has at most one enrollment in each Claude Academy course, so each enrollment under a `course_id` represents a different member.